The API's built-in summarization prompt for on-demand compaction (Claude API beta `compact-2026-09-04`) includes three directions on Claude Opus 5.6 and Claude Sonnet 5.6. It tells Claude to leave out values that the system prompt or system messages say not to reveal, to keep the rule that protects each value, and it permits what the user shared. Custom `instructions` replace this prompt, so they should restate all three. A summary can still include confidential values, so don't show it to end users.